`OTEL_*` environment variables, which configure Claude Code's OpenTelemetry export, aren't passed to the subprocesses Claude Code spawns. That includes the Bash tool, hooks, MCP servers, and language servers. An OpenTelemetry-instrumented application run through the Bash tool therefore doesn't inherit Claude Code's exporter endpoint or headers. If it needs to export its own telemetry, set the variables in the command. Here `<your-command>` is a placeholder for the application.

```bash
OTEL_EXPORTER_OTLP_ENDPOINT=http://localhost:4317 <your-command>
```